Each time a new model is announced, a structural biologist reads its headline scores and still cannot say whether it would help with her analyses. The Claude Academy course AI Fluency for Scientists (beta) notes that new models come out often and that their public scores say little about a person's own work. Its section "Set benchmarks for the progress that matters to you" has her build a personal five-task benchmark, a repeatable way to measure whether AI is getting better at the tasks she cares about. She also decides in advance what she will do when it does improve. With the benchmark ready, she can tell in minutes whether a newly released model is better at her work.